**Org admin here, stuck enabling HIPAA in the Claude Console. Support or sales?**

It depends on what the **HIPAA compliance** card shows. When the card is there but its **Enable** button is disabled, contact Anthropic support (https://support.claude.com) or your account team.

A missing card has two cases. If your company confirmed that the organization doesn't process protected health information (PHI), the card is hidden, and PHI workloads need a separate organization. For any other cause, reach the Anthropic sales team (https://claude.com/contact-sales). Anthropic then executes the Business Associate Agreement (BAA) and enables HIPAA readiness for your organization.